**Geekbot in the Claude Marketplace**

Geekbot appears in the Claude marketplace at claude.com/marketplace/plugins/geekbot under the tagline "Run standups and polls". Its listing says that users can run async standups, team updates, check-ins, polls and surveys, and get progress summaries in Slack and Microsoft Teams. An async standup is a status meeting in which members report in their own time instead of gathering at once.

The listing describes Geekbot as an assistant for Slack and Microsoft Teams, aimed at remote and hybrid teams. It says that Geekbot helps those teams automate standups, daily updates, team check-ins, status reports and any kind of poll or survey. Employee feedback, developer pulse and leadership trust are the survey examples it names.

Once Geekbot is connected to Claude, a user can submit standup reports, answer daily check-ins, create polls and surveys, review team updates, read status reports and summarize weekly recaps. A Geekbot paid plan is required for this feature.

The integration exposes its functions as tools, which are named operations that Claude can call. The listing names 17 of them, in alphabetical order:

1. `create_out_of_office`
2. `create_poll`
3. `create_standup`
4. `delete_out_of_office`
5. `delete_report`
6. `edit_out_of_office`
7. `edit_report`
8. `get_current_user`
9. `get_poll_participation`
10. `get_poll_results`
11. `get_standup_participation`
12. `list_out_of_office`
13. `list_polls`
14. `list_reports`
15. `list_standups`
16. `list_team_members`
17. `post_report`